`auth_token` is the argument that gives the Anthropic Python SDK client a customer's OAuth access token from Claude Platform Linked billing (beta). The token takes the place of your operator service account's credential:

```python
client = anthropic.Anthropic(auth_token=customer_access_token)
```

With the `ant` CLI, set `ANTHROPIC_AUTH_TOKEN` to the token for the command. In a raw HTTP request, put the token in the `Authorization` header as a bearer token, and leave out the `x-api-key` header.